## Choosing where browser downloads go

Where downloaded files land is decided by the driver, which should use a single directory reserved for downloads, separate from all upload roots and inaccessible to the model's other tools. The file policy in the Anthropic TypeScript SDK's beta browser toolset (`browser_toolset_20260801`) relocates nothing; it limits which download paths the model is shown, and that applies only when `exposeDownloadPaths: true` is set. Its comparison against the upload roots uses the literal strings, case-insensitively, so symlinks must be replaced by real paths. The setting in question is `downloadDir` on `BetaNodeFilePolicy`, for example `downloadDir: '/task/downloads'`.